**For a Seedance video split into several segments, I assumed the no-music line only has to go in segment one, since `--reference-audio` keeps things consistent afterward. Is that how QuickDesign handles it?**

It isn't. The QuickDesign skill says that `--reference-audio` provides voice continuity, but that this continuity does not carry the music and subtitle suppression from one segment to the next. For a multi-segment Seedance video, the skill therefore puts both lines in every segment's prompt:

```
No music score. No subtitles or on-screen text.
```

A video made of three segments, for example, has those two sentences in all three prompts, including the ones that use `--reference-audio` to keep the voice the same.